**Q: I'm new to the AWS Core plugin for Claude. Which actual database products does it mention by name? I'm mostly curious about Oracle and Aurora.**

Both appear. The listing for AWS Core in the Claude plugin marketplace names Oracle Database@AWS, and it names Aurora twice: as Aurora PostgreSQL/MySQL and as Aurora DSQL. The database services named in the listing include:

- Aurora PostgreSQL/MySQL
- Aurora DSQL
- RDS
- Oracle Database@AWS
- DynamoDB
- DocumentDB
- Keyspaces
- Neptune
- Timestream

These services are given in connection with the plugin's skills to select and operate databases, which span relational, key-value, document, wide-column, graph, time-series, and in-memory engines. AWS Core as a whole is meant for building, deploying, and operating applications on AWS.